Creating equal value categories and placing a role in one of them are the actions named by `create_equal_value_categories` and `add_role_to_equal_value_category`. Two further tools, `check_euptd_first_time_setup` and `check_euptd_readiness`, are checks whose names refer to first-time setup and to readiness. All four appear in the tool list of the Ravio MCP, the integration on the Claude marketplace that gives Claude access to Ravio's compensation benchmarks and the user's own pay and salary bands.